A help desk technician is setting up Claude Desktop on a new hire's Windows PC. The installer halts with an error about another installation being in progress. The technician looks around, finds nothing else installing, waits ten minutes, and gets the same error on the next attempt.

This is the concurrent installation error, a Windows-specific issue with installing Claude Desktop. When the error names an installation in progress and there isn't one, the step to try is running the installer as Administrator. The condition matters: the advice covers the case where no other installation is actually underway, which the technician has already confirmed. She closes the error and launches the same installer again, this time as Administrator.